When a Microsoft Entra token used for Claude API Workload Identity Federation leaks, the response is to disable the federation rule, the Anthropic record that matches the token's claims. Matching that rule narrowly on the `oid` claim (a managed identity's object ID) keeps the set of identities able to exchange tokens small. How long a leaked token remains usable for exchange grows with the lifetime that the federation issuer accepts, and that lifetime is the issuer's `max_jwt_lifetime_seconds` setting.